**Who made the key, or whom does it act as?**

"Which keys did this User create?" and "Which keys act as this user or service account?" are separate questions when reviewing an organization's Claude API keys, and each has its own filter. For the question about authorship, pass the User's ID in `created_by_user_id`. For the question about the identity a key acts as, pass the ID in `principal_ids[]`. Both are optional query parameters of List API Keys (`GET /v1/organizations/api_keys`), which is in beta.